A developer refining a Claude-based ticket router studies a batch of misrouted tickets and adds prompt rules to fix them. Those tickets now route correctly, but the score on tickets kept out of the analysis does not budge.

The Claude API skill's hill-climbing workflow (`/claude-api hillclimb`) splits eval cases in two. The train split holds the cases that an analyzer subagent reads to find failures, and the test split measures the real result. When train goes up and test doesn't, the change has overfit to the cases the analyzer read.

The prescribed response is to revert the change and try a different angle next round. For the router, that means removing the new rules despite the better train number, because the figure that matters at the end is the test-set delta versus the starting point.